A documentation engineer wants Claude to reach his team's internal wiki server. He copies the server's full address, path included, into the proxy settings for his Anthropic MCP tunnel, and the value is refused when the configuration loads.

Anthropic's mcp-proxy, the container that routes tunnel traffic by hostname, takes the address of the upstream (the MCP server it forwards to) as `scheme://host:port`. The port is mandatory, and a path is not allowed: the proxy rejects a path in the upstream value at config load. The `/create-docker-mcp-tunnel` command in the mcp-tunnels plugin gives this valid form for `config/mcp-proxy.yaml`:

```yaml
routes:
  wiki: http://wiki-mcp.internal:8080
```

The path belongs in the address that the caller uses instead. Claude reaches the routed server at `https://<subdomain>.<tunnel-domain>/<path>`, where the path is whatever the upstream serves.